A tennis club's assistant reserves courts through the city's booking site. In a single reply Claude asks to tick the terms checkbox, click the pay button, and send a note to the venue. The developer had planned to show members a summary after each reply finished running.

That summary would arrive too late. With the browser use tool (`browser_toolset_20260801`), one turn can carry several calls, which your application runs in order. A human should confirm consequential actions and anything requiring affirmative consent: purchasing, modifying accounts, messaging, and accepting terms. This turn contains three of those.

Put the check in your executor, the code that carries out Claude's calls, and run it before each call rather than once per turn. If a call fails, stop there and answer every later call with `is_error: true` and the text `Not executed: an earlier action in this turn failed.`